Organization webhook endpoints and user profile enforcement events were added to the Anthropic Python SDK in version 1.17.0 (2026-10-20). More webhook events followed. Version 2.7.0 (2026-11-09) added `user_profile.program_status_updated`, version 2.10.0 (2026-11-17) added events for external key failure and recovery, and version 2.13.0 (2026-11-23) added events for external storage failure and recovery.